**Q: The Zoho CRM integration for Claude is read-only, right? I assumed it could search records but not touch them.**

No, it has tools for writing as well. The Zoho CRM MCP (Model Context Protocol) server listed in the Claude marketplace provides six tools that change records: `Create_Records`, `Update_Record`, `Update_Records`, `Upsert_Records`, `Delete_Record` and `Delete_Records`. Between them they cover creating, updating, upserting and deleting. Updating and deleting each come in a singular and a plural form, whereas creating and upserting are listed only under the plural names `Create_Records` and `Upsert_Records`. These six are part of the server's 24 tools, next to reading tools such as `Search_Records` and `Get_Record`.